A freelance event planner who let an AI handle scheduling in her browser wished she had finer say over what it could touch and when it had to ask first. Anthropic anticipated that kind of need when it launched the Claude in Chrome pilot in August 2025. Claude in Chrome is an extension through which users instruct Claude to take actions in Chrome. At launch, users could grant or revoke Claude's access to specific websites in Settings, and Claude asked before high-risk actions like publishing, purchasing, or sharing personal data. Anthropic said it would develop more sophisticated permission controls, and that it would base them on what the pilot taught it about how users want to work with Claude in their browsers.